**Token issuer for agents on self-hosted Claude Managed Agents: Anthropic or us?** *I'm drawing the auth diagram and put Anthropic as the signer, copied from our hosted setup.*

Replace that box with your server. On the hosted service, Anthropic signs workload authorization grants. A self-hosted server doesn't offer those Anthropic-signed grants, because it is its own token issuer.

The equivalent on your deployment is to have the server sign a token for each agent. In the diagram, the signature on an agent's token should originate from the self-hosted server, and any part of your application built around grants that Anthropic signs belongs on the list of things to change before you migrate.